A company sells a contract-review tool to law firms and serves them through Claude Platform under Anthropic's Enterprise Frontier Safeguards (EFS) program, which it is approved to offer to its customers. One firm is leaving. An engineer has switched off the firm's logins in the product and wonders what remains on the Claude side.

This task is called ending EFS for a customer, and it involves actions such as these:

- Moving the customer's traffic off EFS.
- Removing the customer's eligibility mark.
- Deleting the customer's user profile, the record that carries the `programs.efs` status.

Two of these change what the platform's status checks return. Once the mark is removed, `programs.efs` reads `null` (`None` in Python), which is expected. If a `user_profile.program_status_updated` webhook event names a deleted profile, retrieving that profile returns a 404 error.